An intern has been asked to sketch an outline, with rough page counts, for the book that buyers will receive in a company sale. She has never seen one and doesn't know which chapter comes first or which deserves the most space.

The cim-builder skill, part of the Investment Banking plugin in Anthropic's anthropics/financial-services repository, sets out a standard table of contents for a Confidential Information Memorandum (CIM) in eight sections:

- I. Executive Summary, 2-3 pages
- II. Company Overview, 3-5 pages
- III. Industry Overview, 3-5 pages
- IV. Growth Opportunities, 2-3 pages
- V. Customers & Sales, 3-5 pages
- VI. Operations, 2-3 pages
- VII. Financial Overview, 5-8 pages
- VIII. Appendix

The Financial Overview gets the largest allowance of the seven sections with page ranges, and the skill assigns no page range to the Appendix.